Someone interrupts a long document review in Claude Managed Agents (beta), steps away, and plans to pick it up later. Two risks follow. First, the dynamic workflow runs in that session may have paused or may still be working, and the event stream might show no sign of which. Second, the runs might stay put until a `user.message` asks the agent to continue them, while the lifetime of a paused run might go on elapsing. A run left that way can finish with `timeout_error`.